Every requested action in a car rental back-office agent goes to one local function, which fails on tools the developer never wrote and happily runs ones a clerk refused.

The reference Python loop for Claude Managed Agents routes each call by its recorded state, using the event's `evaluated_permission` when nothing is recorded:

```python
def next_step(call):
    state = states.get(call.id, call.evaluated_permission)
    if state == "ask":
        return confirm
    if call.type != "agent.custom_tool_use" or state in ("deny", "closed"):
        return None
    if state == "allow":
        return run
    raise RuntimeError(f"Not running {call.id}: its permission is {state}")
```

`ask` leads to `confirm`, the user prompt, whatever the tool type. `allow` leads to `run` solely for custom tools, the ones your client executes. Denied and closed calls need nothing. A custom call with any other value raises `RuntimeError` and stays unexecuted. Custom tool permission policies require `anthropic` 2.19.0 or later.